After a buyer picks a finisher, an accounts payable specialist searches the company's business system for the order and finds nothing. She asks whether the assistant failed to place it.

Nothing failed. In Anthropic's claude-for-manufacturing plugin, the `supplier-quote-request` skill records the buyer's choice in a selection record, and that record has a required boolean named `po_raised`. From this skill the value is always `false`:

```yaml
po_raised: false
```

The reason given in the plugin's supplier-bid contract is that a purchase order is raised by the buyer in the ERP, meaning NetSuite or Infor M3. The skill writes nothing to the ERP when it records a selection. Even a record with `decision: award` carries `po_raised: false`, as the contract's worked example shows. For the order to exist, the buyer has to raise it in NetSuite or Infor M3.